If an existing agent calls `claude-mythos-preview`, `claude-mythos-5`, `claude-mythos-5-1` or `claude-mythos-5-2`, its model is on the supported list for managed agent infrastructure. An agent on `claude-fable-5`, `claude-fable-5-1` or `claude-fable-5-2` is covered too. Those seven IDs, four Mythos and three Fable, join the supported Opus, Sonnet and Haiku models as choices for Claude Managed Agents, a Claude Platform feature in beta.